Absolute paths from one laptop fill the traces of an eval for a newsletter builder, where Claude writes an HTML email for each brief. The developer saved the files to a desktop folder and pasted those locations into the results.

The claude-api skill's eval format expects a different layout. A file the model generated is written under the variant directory, such as `baseline`, and referenced on the assistant turn that produced it:

```json
{"role":"assistant","content":"...","attachments":[{"kind":"html","ref":"baseline/out/case_3.html"}]}
```

Every `ref` is relative to the flow root, the `.claude/hillclimb/<flow>/` directory that the report builders read. This holds for both reports. The full viewer (`build-report.mjs`) renders the email from that path, while the lite report (`build-report-lite.mjs`) only links the trace file and leaves the reviewer to open the referenced path directly.